Routings and drawings can change between one job and the next, so having made a part before does not excuse it from review. A repeat part with a current routing skips model building but not Gate 3, where the estimator confirms its operation list and tolerance reading. When the sole routing on hand is for an older revision, it is shown for reference and never used for a price, and the design step (step 7) proceeds as if there were none. Claude for Manufacturing's rfq-to-quote skill sets both rules.